A schedule, an API call or a GitHub event can each start a cloud run of a saved setup, made up of a prompt, repositories and plugins that are stored only once. This is how Claude Code handles recurring work, a capability Anthropic marks as beta on its Claude Code for Enterprise page. Every run that results is a full session, so a person can open it, follow its progress and steer it.